Suppose a Messages API request to Claude contains three documents and you want the answer to point to supporting passages. Switching citing on for two of them and leaving the third off is not possible, because the Claude API does not let a request combine cited and uncited documents. To use the citations feature here, all three `document` blocks need `citations.enabled=true`.